**The bug bounty rules aren't spelled out in the claude-code-action repo itself, they're over on HackerOne, right?**

Correct. SECURITY.md, the security policy in the anthropics/claude-code-action GitHub repository, has a short part headed "Anthropic Bug Bounty" that does not list the rules. It says that Anthropic's Bug Bounty Program Guidelines are defined on Anthropic's HackerOne program page, at https://hackerone.com/anthropic. HackerOne is also where Anthropic's security program is managed, according to that policy. The program page with the guidelines is a separate link from the HackerOne submission form, which the policy names for reporting validated vulnerabilities in Claude Code Action.